**Code review: creating Claude Platform user profiles with the Python SDK**

The change under review creates a user profile, the record whose `uprof_` ID attributes API requests to one end customer. This customer is a company buying API access from us, hence `passthrough`.

```python
client = anthropic.Anthropic()

profile = client.user_profiles.create(
    access_type="passthrough",
    external_user_details={"reference_id": "cust-8f2a1c", "country": "US"},
)

print(profile.id)
```

**Comment 1: persist the returned ID.** Printing `profile.id` isn't enough. Write it to the customer record and have every service instance read it there. The SDK can retry a request that times out, so this single call can leave two profiles behind. The ID in the response is the only one we should store or send.

**Comment 2: the duplicate needs no urgent handling.** The pull request description treats a second profile as an incident. It is harmless. We can delete it when convenient.

**Comment 3: deletion has a precondition for attached profiles.** The follow-up ticket proposes a general cleanup job that deletes unused profiles. A profile attached to a workspace can be deleted only after that workspace is archived, and an archive can't be reversed. The job should skip attached profiles and leave that decision to a person.

**Comment 4: state which credential runs this.** Creating or managing profiles calls for an access token with the `workspace:developer` scope and a sufficient role; an Admin API key isn't needed. For a service account, developer or admin is enough, held in the organization or in the workspace. An engineer running the script under a personal credential must be a developer, admin, owner, or primary owner in the organization.

**Verdict:** approve once comment 1 is addressed.